**If vault credentials reach every thread, how do I keep one agent away from an MCP server it has no business calling?**

Control it through the agent definition. In a Claude Managed Agents (beta) multiagent session, declare on each agent only the MCP servers it needs. That method doesn't work for inline agents, the unsaved agents defined at delegation time, because they use the servers and tools of the agent the session runs. To permit only agents you've listed, disable `inline_agents` under both `subagents` and `workflows`, and list at least one agent in each:

```json
{
  "multiagent": {
    "type": "multiagent_20261001",
    "subagents": {
      "type": "enabled",
      "inline_agents": { "type": "disabled" },
      "predefined_agents": ["agent_01J8XkN5uT3vHpLqRfWdY2"]
    },
    "workflows": {
      "type": "enabled",
      "inline_agents": { "type": "disabled" },
      "predefined_agents": ["agent_01Lm4cV8yQ2tNs7XbKdR5h"]
    }
  }
}
```

Disabling inline agents with an empty list returns a 400 error. The `multiagent_20261001` type isn't available on Amazon Bedrock.